The accessibility-review skill in Anthropic's Design plugin (knowledge-work-plugins repository) lists four criteria under Perceivable in its WCAG 2.1 AA quick reference. Criterion 1.1.1 requires alt text for non-text content, and 1.3.1 requires that info and structure be conveyed semantically. Criterion 1.4.3 sets a contrast ratio of at least 4.5:1 for normal text and 3:1 for large text. Criterion 1.4.11 sets non-text contrast of at least 3:1 for UI components and graphics.